**How long Claude Code keeps session transcripts**

Thirty days is the default retention period for the transcript files that Claude Code saves for each session. The files are not kept forever; they age out according to the retention sweep rules, Claude Code's cleanup of old transcripts. Anyone who wants a period other than 30 days edits `settings.json` and sets the `cleanupPeriodDays` setting there.